**Should I hand-write an instruction like "this is a search query" in front of my text before sending it to Voyage AI?**

There's a parameter for that. When you set `input_type`, Voyage AI puts a fixed prompt ahead of your text and then embeds the combined string.

With `input_type="query"`, the prefix is `"Represent the query for retrieving supporting documents: "`. The question "When is Apple's conference call scheduled?" is embedded as "Represent the query for retrieving supporting documents: When is Apple's conference call scheduled?"

With `input_type="document"`, the prefix is `"Represent the document for retrieval: "`, followed by the passage you supplied.

Send your raw text and pick the value that matches its role. For RAG and every other retrieval use case, always set one of the two rather than omitting the parameter or passing `None`.